**Q: I thought Bigdata.com in Claude had a single tearsheet tool for companies. Am I missing others?**

You are missing five. Bigdata.com's Claude marketplace listing shows six tearsheet tools in total, each named for its subject. Besides bigdata_company_tearsheet, there are bigdata_country_tearsheet, bigdata_etf_tearsheet, bigdata_market_tearsheet, bigdata_portfolio_tearsheet and bigdata_sentiment_tearsheet. All six share the bigdata_ prefix and the _tearsheet suffix, so they are easy to spot in the tool list. The subjects covered are therefore company, country, ETF, market, portfolio and sentiment, and the company one, bigdata_company_tearsheet, is only one member of that group in the Bigdata.com listing.